**The review doc Claude Cowork wrote doesn't sound like me, and I'm not sure which parts to double-check. Any tips?**

There's a fix for each problem. For voice, find an example you like and drop it into the working folder, the folder Cowork reads from. Claude Cowork matches its structure and voice. For checking, add this to your prompt:

```
flag anything you're not confident about
```

That asks Cowork to mark its uncertainty, so you know where to look first when you review the draft. Both techniques apply to a sales pipeline review, where the example sits beside your pipeline export and stage criteria and the extra phrase is added to the scoring prompt.